**Q: Comparing October and late November 2026 exports from the Compliance API Activity Feed, I see fewer social logins and sign-outs, but SSO volume looks flat. Explanation?**

A change on November 13, 2026 fits that pattern. From that date, the Activity Feed recorded activities that belong to a member's account only when the member's email address was on a domain that your parent organization had verified. Such activities included sign-outs, account deletions, and sign-ins by email link or social login.

SSO sign-ins continued to be recorded as before, which is why that series held steady. The missing entries most likely come from members whose addresses are on unverified domains. Verifying those domains was the way to record them, and doing so can affect SSO.